Tool runner loops in the Claude SDKs (beta) branch on whether your loop body modified the message history. If the history is untouched and Claude's message contains tool calls, the runner appends the assistant message together with the tool results and starts another iteration. If the history is untouched and no tool calls are present, the loop exits. If your code did change the history, the automatic append is skipped, and the runner works from your state exactly as you left it.